**The `display` field of `thinking`**

`display` determines whether thinking blocks in a Claude API response contain text. On Fable 5/5.1/5.2, Mythos 5/5.1/5.2, Opus 4.7+, and Sonnet 5+, it defaults to omitted, which leaves the thinking text empty. Setting it to `"summarized"` opts in to receiving that text. In the TypeScript SDK the request property reads:

```typescript
thinking: { type: "adaptive", display: "summarized" },
```